Dana has just saved her commentary request as a Claude skill named variance-commentary, and she doesn't want to discover at the next month-end that the saved version dropped something. She needs a check she can run today, using a result she already trusts.

One test run does it. She opens a new chat in the same Claude project, the place holding her template and exports, and types:

```
/variance-commentary
```

She gives it the same cost center and month as her original request, then compares the new draft with the first one. Because the inputs are identical, the comparison shows whether the skill reproduces her request. After the next close, she adds the new export to the project and runs the skill again for that month.